**Q: "Apply" versus "View" on the Enterprise Frontier Safeguards card in the Verification Portal: what's the difference?**

The two labels show where your company stands with approval. Enterprise Frontier Safeguards (EFS) is a beta offering for eligible organizations only, so an organization that Anthropic hasn't approved has to apply before it can get access.

**Apply** on the EFS card at portal.anthropic.com means the application is still to be made, and that is your next step. **View** means your company has applied already, so what remains is waiting for Anthropic's decision. If you can't sign in to the portal, or neither label explains why your organization has no access, ask your Anthropic account team or contact Anthropic support.